Claude skills are custom instructions, written in SKILL.md files, that extend Claude's capabilities for specific tasks or domains. They are not limited to running one at a time. Anthropic's guide "How to create Skills," published November 19, 2025, states that multiple skills can activate simultaneously, with one condition: the skills address different aspects of a complex task.